At the start of every week, a sales manager types out the same request for a pipeline summary. Her colleague in accounting repeats a similar chore four times a year. Both would rather describe the job one time and stop retyping it.

Scheduled tasks in Claude Cowork address this. Anthropic's Claude Cowork product guide explains that a user saves a task once and then has two ways to run it. One is on demand, whenever the user wants it. The other is on a cadence, meaning a repeating schedule; the guide's examples are "every Monday morning, every quarter close, every Friday at five." The sales manager can save her summary and set it for every Monday morning, while the accountant can set his task for every quarter close.